**Working with Zoom Phone alert settings**

Changing one Zoom Phone alert setting means sending PATCH to `/phone/alert_settings/{alertSettingId}` (`UpdateAnAlertSetting`). That same path returns details with GET (`GetAlertSettingDetails`) and removes the setting with DELETE (`DeleteAnAlertSetting`). A new setting is created by POST to `/phone/alert_settings` (`AddAnAlertSetting`), where GET lists settings with a paging query (`ListAlertSettingsWithPagingQuery`). The Zoom plugin's Phone reference files these 5 operations under the Zoom Phone API's Alerts tag.